To make most of a tool library load on demand with a Claude 4.5 or later model, a Claude API request still carries the complete set of definitions in its `tools` array. It also includes a search entry such as `tool_search_tool_regex_20251119`. Not everything can be held back: one or more tools must load immediately, and normally that is the tool search tool. Each tool meant to wait for discovery gets the field `defer_loading: true`:

```json
{
  "name": "get_weather",
  "description": "Get current weather for a location",
  "input_schema": {
    "type": "object",
    "properties": {
      "location": { "type": "string" }
    },
    "required": ["location"]
  },
  "defer_loading": true
}
```